**I assumed Anthropic keeps retrying a failed S3 write until our bucket comes back, however long that takes. True for Enterprise Frontier Safeguards?**

Retries are limited. With Enterprise Frontier Safeguards (EFS, in beta) and an Amazon S3 bucket, Anthropic retries failed writes of Sealed Safety Data (encrypted prompts, responses, and model reasoning) only for a limited time, then deletes whatever hasn't arrived. How soon depends on the platform. On Claude Platform, deletion happens about 72 hours after the request. On any other platform, such as Claude Platform on AWS, it can happen as early as about a day after the request. The data isn't redirected to Anthropic-managed storage, so report a failure to your Anthropic account team as soon as you see one.